Customers of a furniture assembly chat helper often ask a question, go off to tighten bolts for fifteen minutes and then return. The developer notices that the instruction manual he had Claude store is being charged as newly written after these pauses, and he looks for a permanent storage type to switch on.

Prompt caching on the Claude API has no such type. The only supported cache type is `ephemeral`, passed like this in the Python SDK:

```python
cache_control={"type": "ephemeral"}
```

A cache entry has a 5-minute lifetime unless the 1-hour duration is set, so a fifteen-minute gap outlasts the default. The type value stays `ephemeral`, and the choice available to him is the lifetime. The 5-minute default suits quick exchanges, while the 1-hour duration is long enough to cover the pauses his customers take.